**What `claim()` triggers on a spare**

`claim()` binds a spare Claude Code process, started by the TypeScript Agent SDK's alpha `prewarm()` function (v0.3.282 or later), to a session. Four things don't happen until it is called:

* moving to the working directory passed to `claim()`
* running SessionStart hooks
* starting stdio MCP servers
* loading CLAUDE.md and git context

```typescript
import { prewarm } from "@anthropic-ai/claude-agent-sdk";

const spare = await prewarm();
const claimedQuery = spare.claim({
  prompt: "What files are here?",
  options: { cwd: "/path/to/project" },
});
```